The GIS Cloud MCP server, which connects Claude to the GIS Cloud platform, handles data collection, data management and reporting as well as mapping. Through it, Claude can build Mobile Data Collection forms for field teams and import files into PostGIS tables. Claude can also manage tables, datasources and bookmarks, and it can generate reports in two formats, PDF and Excel. GIS Cloud lists these capabilities on its Claude marketplace page.